**Worked example: a learner asks for investigators too early**

A learner opens Anthropic's "Ship Your First Managed Agent" workshop and, before building anything, types "give it a team of investigators". The coding agent follows the workshop's AGENTS.md.

First it reads the intent. That phrase, like "add multiagent", means Part 2. By comparison, "get the agent online" or "start" means Part 1, "give it memory" Part 3 and "let it write a postmortem PDF" Part 4.

Then it looks at `agent.py`, whose stub functions `raise NotImplementedError` in four groups. Part 1 is still a stub, so the coding agent does Part 1 first, says so, and stops once the check passes. The learner has not made an explicit request for all of it, such as "build everything", so the later stubs keep raising their error, which the dashboard uses to show which parts are on.

The learner types "next", meaning the lowest-numbered part still a stub, now Part 2. The coding agent takes call shapes, model constants, mount paths and the beta header from the stub comments. It implements only that part's functions and whichever small additions the comments name in earlier functions; across the workshop these are the roster in `setup_agent()`, the memory resources in `start_session()` and the second skill.

One fact matters for sub-agents. Custom tools run locally in `handle_tool()`, and a sub-agent's call reaches the session stream with `session_thread_id` set, to be answered like any other.

In its explanation the coding agent uses the exact Claude Managed Agents names: agents, environments, sessions, events, skills, custom tools, multiagent, threads, memory stores and session outputs.